**Incident review: read-only documentation became writable again**

*Background.* A Claude Enterprise organization manages a Claude Tag Bundle through the Claude Tag API, which is in beta and offered only to Claude Enterprise organizations. A Bundle gives Claude GitHub access wherever it is attached in Slack, using a write access list (`repositories`) and a read-only list (`read_only_repositories`). The team had also limited manual changes.

*What happened.* On Monday the deploy pipeline placed `acme/api` in the read-only list with this Python SDK call:

```python
client = anthropic.Anthropic()

client.beta.organization.claude_tag.bundles.repositories.update(
    "capp_011CZkZjLP1cWxj5EtMmdgbq",
    repositories=["acme-labs/*", "acme/web"],
    read_only_repositories=["acme/api", "acme/docs"],
)
```

Two days later an admin opened the Bundle in claude.ai and gave `acme/api` write access again. That edit took effect, and a read on Thursday showed the repository back in `repositories`.

*Cause.* The team had assumed that limiting manual changes froze the lists. It doesn't. People can edit a Bundle's repositories in claude.ai under that limit, and whichever change comes later is the one that stands. No lock exists for the lists, so anything a pipeline writes can be overridden by a subsequent claude.ai edit.

*Evidence.* A change to a Bundle's repositories records an event in the Claude Tag Activity Feed, so the reviewers looked there alongside the pipeline's own logs.

*Follow-up.* The pipeline now reads the Bundle on a schedule and reports differences from the stored lists. It also reads again right before each update, because the risk runs in both directions: an update drops every repository missing from a list it sends, including one that somebody added in claude.ai after the last read.